**The `traceparent` header on Claude Code model requests**

The `traceparent` header carries W3C trace context, and on a model request it contains the context of the `claude_code.llm_request` span. While beta tracing is active, Claude Code adds it to requests from the conversation and from subagents that go directly to the Anthropic API, or to Claude Platform on AWS with `ANTHROPIC_AWS_BASE_URL` unset. Other routes need an opt-in: Amazon Bedrock, Google Cloud's Agent Platform, Microsoft Foundry, and Claude Platform on AWS with `ANTHROPIC_AWS_BASE_URL` set.

```bash
export CLAUDE_CODE_PROPAGATE_TRACEPARENT=1
```